Three endings are possible for a Claude API cost-optimization report. It can ask for a measurement budget, it can name an eval as a prerequisite, or it can conclude that nothing should be altered. The third applies when every lever fell short of the ranking floor. In that case `/claude-api cost-optimize` treats the pass as successful, invents no lever to fill the space, and gives its changes deliverable as "no changes recommended".